**Q: I assumed any key could read another organization's plugin marketplace through Terraform as long as I pass the right `organization_id`. Is that how it works?**

No. In the Anthropic Terraform provider's `anthropic_beta_plugin_marketplace` data source, reading a different organization is limited to a `read:org_audit` or `read:compliance_org_data` key created for all of a parent organization's linked organizations. Even that key gets a 404 if the organization is not a child of the key's parent, or if the Plugins API is not available there.

Any other key may pass only its own organization's ID in `organization_id`, and naming another organization returns a 404. One case makes the otherwise optional argument mandatory: a key with no organization of its own must always pass `organization_id`.